**My understanding is that the ai-tool-handoff summary also tells you what got carried forward into the rest of the deal work, not only what Kira or Luminance found. Correct?**

Correct. The summary template of the ai-tool-handoff skill, in the corporate-legal plugin of Anthropic's claude-for-legal repository, ends with two totals placed below the Results table. One states how many findings were added to diligence issues. The other states how many consents were added to the closing checklist. In the template the two closing lines appear as:

```markdown
**→ [N] findings added to diligence issues**
**→ [N] consents added to closing checklist**
```